**Select agents** is the console option that changes which agents risk detection reviews in self-hosted Claude Managed Agents. To reach it, click **More actions** (⋯) and then **Select agents**. Risk detection is the feature that checks the recent sessions of chosen agents for risks, and this option edits that choice of agents.